**Glossary: the vocabulary of server-evaluated tool calls in Claude Managed Agents**

**Permission policy.** The `permission_policy` setting that controls whether an agent's tool calls run automatically (`always_allow`), wait for approval (`always_ask`), or are evaluated one at a time by the server (`auto`).

**Evaluation.** The server's check of a single call under `auto`. It looks at the input of that call and at everything the session contains up to that moment, so the tool's name alone does not settle the result. One `bash` command may go through while a later `bash` command does not. Each call ends in exactly one of the three outcomes below.

**Runs.** The outcome for a call that the server found safe. Execution proceeds as it would under `always_allow`: the client is not consulted, and no person sees the call beforehand. Custom tools differ, because the application executes them. Their calls do reach the client, marked `allow`.

**Denied.** The outcome for a call rated high-risk. The tool never executes. In its place the agent receives a tool result with `is_error: true` and the message `Permission to use {tool_name} has been denied.` The session itself keeps running.

**Pauses.** The outcome when the server reached no determination. The session waits exactly as it does for an `always_ask` tool, until the client sends a confirmation.

**Confirmation.** A `user.tool_confirmation` event that answers a paused call. Its `tool_use_id` holds the event ID of the call, which starts with `sevt_`, not a `toolu_` ID:

```json
{ "type": "user.tool_confirmation", "tool_use_id": "sevt_abc123", "result": "allow" }
```